**Q: I'm new to this. How does Anthropic's privacy-legal plugin know what our privacy impact assessments are supposed to look like?**

It keeps that information in the "PIA house style" section of its practice profile, which the cold-start interview writes. PIA is short for privacy impact assessment, and the seed PIA is one representative assessment that you supply during setup.

The template's fields for that section are the trigger (what requires a PIA, such as new data collection or a new vendor), the format extracted from the seed PIA, the depth (typical length and level of detail), and the sign-off (who approves). It also stores the template structure taken from the seed PIA, meaning the section headings and the rough content of each. The plugin's `/pia-generation` skill uses these as its default template.